**Troubleshooting: a hook in the Claude Agent SDK (Python) never writes its log**

*Symptom.* An agent built on the Claude Cookbook's chief of staff example (published September 12, 2025) saves a report in `chief_of_staff_agent/output_reports/`, but no entry appears in `chief_of_staff_agent/audit/report_history.json`.

*What should happen.* A hook is a script that runs automatically around a tool call. The example registers `report-tracker.py` as a PostToolUse hook, meaning that it runs after the tool completes, for both the Write and Edit tools. Creating or changing a report should therefore leave a record in `report_history.json`. The Write half of the `hooks` entry looks like this, and a second block repeats it with `"matcher": "Edit"`:

```json
{
  "matcher": "Write",
  "hooks": [
    {
      "type": "command",
      "command": "$CLAUDE_PROJECT_DIR/.claude/hooks/report-tracker.py"
    }
  ]
}
```

*What to check.* Look at `setting_sources` in `ClaudeAgentOptions`, the option that selects which filesystem settings load. The value `"project"` brings in `.claude/settings.json`, shared settings, CLAUDE.md and slash commands. The hook configuration is not in that file. It lives in `.claude/settings.local.json`, which belongs to the `"local"` source, so a list holding only `"project"` leaves the hooks unloaded.

*Fix.* Name both sources:

```python
from claude_agent_sdk import ClaudeAgentOptions

options = ClaudeAgentOptions(
    model="claude-opus-5-5",
    cwd="chief_of_staff_agent",
    allowed_tools=["Bash", "Write", "Edit", "MultiEdit"],
    setting_sources=["project", "local"],
)
```

Run the report request again and open `report_history.json` to confirm the new entry.

*A fix to avoid.* Since claude-agent-sdk 0.2, leaving `setting_sources` unset loads every source, including `"local"`, but it also pulls in your personal `~/.claude` settings. An explicit list keeps you in control of what the agent loads.